Individually, each edit looked harmless. A coordinator at a moving company, which uses Claude to estimate household inventories, changed security sign-off after sign-off over a lunch break, and the IT manager would have liked to hear about the sheer volume.

Anthropic's sample burst rule for Security posture on Claude Platform alerts when one person makes more attestation changes in a short time than is usual for the organization. It runs in a SIEM (security information and event management system) over stored Compliance API Activity Feed activities, deduplicated by `id`:

```sql
type == "org_security_control_attestation_updated"
AND actor.type == "user_actor"
| group by organization_uuid, actor.user_id over a sliding 1 hour of created_at
| where count(distinct id) >= 10
```

The threshold of 10 and the 1-hour window are only examples. The manager should pick both from the company's own activity, and should translate the query into the SIEM's language.